The Amazon Bedrock pricing page, the Bedrock pricing guide and "Cloud platform pricing" are the three references for pricing of Claude on Amazon Bedrock. The first, at https://aws.amazon.com/bedrock/pricing/, and the second, at https://docs.aws.amazon.com/bedrock/latest/userguide/bedrock-pricing.html, come from AWS. The third is Anthropic's and sits in the Claude Platform documentation.